**The safety exception to the eval-based revert**

The safety exception covers one case in a Claude API preserved-thinking migration, the work of stopping edits to sent history from invalidating `thinking` blocks on models such as Claude Mythos 5.1. Normally, a fix that clears its attribution line (the edit printed by `prefix_diff.py`) but moves the quality eval is written down and then reverted. A change that was made for safety is treated differently: the result is still recorded, but the change is left in place despite the movement in the eval.